# In-House and Solo Paths Compared

The `/cold-start-interview` skill, which configures the litigation-legal plugin in Anthropic's claude-for-legal repository, branches by the user's role. Users with the role `solo` run the Solo path and then the Firm-associate path. Users with the role `in-house` or `firm-associate` skip the Solo path altogether.

The skill frames solo practice around caseload, client expectations, retainer or contingency economics and office management. It treats several in-house concepts as inapplicable to a solo: ASC 450 reserves, board memos, outside-counsel oversight and settlement-authority ladders that run up to a general counsel (GC).

| Subject | In-house path | Solo path |
|---|---|---|
| Risk and money decisions | Risk calibration, reserve methodology, settlement authority ladder | Section S2, "Client expectations and economics" |
| Reporting status to a stakeholder | Board or audit committee memo: format, tone, cadence | Written client update, described as the solo equivalent of a board memo |
| Going to someone else | Escalation: channel norms and subject-line convention | Whom the lawyer calls for a second opinion, and on what kinds of matters |

Section S2 replaces the in-house risk questions because, in the skill's reasoning, solos don't run reserves and don't escalate to a GC, and the same decisions show up as client-facing economics. It asks how often clients are updated and in what form, the default posture on settlement conversations, and the lawyer's own framework for case value or exposure.

The in-house House style pillar has items with no counterpart in S2. Besides board memos and escalation, it covers the reserve memo (format and approver), outside counsel directives (email format, cadence, budget posture), privilege conventions and legal hold.